**From no credentials to a live platform: a verification sequence for commerce-agents**

Anthropic's `commerce-agents` repository supports checks at several levels of access. Ordered by what each one needs, they form this sequence.

**Stage 1: no credentials.** The shopping agent or the merchant agent can be driven with a scripted model by using `commerce_common.testing.FakeClient`.

**Stage 2: placeholder credentials.** `tests/test_platform_seams.py` builds every platform client with placeholder credentials. It confirms that both Messages API runtimes bind the client, and that each platform's environment reaches `ClaudeAgentOptions` in both Agent SDK runtimes.

**Stage 3: deploy dry runs.** For Managed Agents, `scripts/deploy_managed_agent.sh` takes an agent directory such as `shopping-agent/managed-agents/shopping-agent`. It performs a dry run unless `--live` is added, which makes it deploy. `scripts/verify_all.py` runs both deploy dry runs.

**Stage 4: a real conversation.** None of the repository's tests holds cloud credentials, so none of them carries out a live conversation on a platform. The deployment guide advises running one on your platform before relying on it. For the Agent SDK shopping agent on AWS Bedrock, the guide's setup is:

```python
from claude_agent_sdk import ClaudeSDKClient
from shopping_agent_sdk import make_options

options, toolset = make_options()
options.env.update({"CLAUDE_CODE_USE_BEDROCK": "1", "AWS_REGION": "us-east-1"})
options.model = "us.anthropic.claude-sonnet-5-5"
async with ClaudeSDKClient(options=options) as client:
    ...
```

This code sets the Bedrock switch and the `us-east-1` region in `options.env`, names the model `us.anthropic.claude-sonnet-5-5`, and then opens the client in which the conversation runs.